The identifier string that a veterinary-booking company shares with Anthropic got pasted into a support ticket, and an engineer asks whether that string alone opens the company's bucket. It does not. For a customer-held Amazon S3 bucket under Claude Platform's Enterprise Frontier Safeguards (EFS), the CloudFormation template gives the ingest, read, maintenance, media-erasure and verify roles a trust statement named `AnthropicRolesAssumeWithExternalIdAndPurpose`. It allows `sts:AssumeRole` only when four tests pass at once:

- `aws:PrincipalArn` matches `arn:aws:iam::804820989669:role/anthropic-storage-broker-*`.
- `aws:PrincipalOrgID` equals Anthropic's AWS organization ID.
- `sts:ExternalId` equals the value built for this stack.
- `sts:SourceIdentity` names a purpose on that role's list, such as `anthropic-efs-read` for the read role.

The pasted string is the external ID, which satisfies only the third test. A caller that holds it but is not one of Anthropic's broker roles fails the ARN test and cannot assume the role.